The Zoom plugin's iOS Meeting SDK versioning reference, found in Anthropic's knowledge-work-plugins repository as part of a partner-built Claude plugin, comments on the changelog file shipped with the Zoom iOS Meeting SDK package. According to the reference, that file only links externally. Its advice in response is that developers keep their own integration delta notes, meaning notes on what changed for their integration, for each release.